Before rebuilding a surf forecast widget, its developer fills in a comparison table of Claude API features. One column records what each feature keeps after a request. The row for getting JSON in a guaranteed shape is still blank, as is the row for exact function arguments.

Both rows belong to structured outputs. Its eligibility for zero data retention (ZDR) is qualified. Under ZDR, prompts and Claude's outputs are not stored. Only the JSON schema is cached, for up to 24 hours since its last use. The same terms cover strict tool use, enabled with `strict: true` on tools, because it uses the same grammar pipeline.

So the wave data in the prompt and the forecast in the reply aren't stored, while the schema with fields like `swell_height` is cached. The table needs one footnote: restrictions apply to Covered Models.